An eDiscovery vendor's collection tool receives a list of twelve people from its customer's records and has to gather their Claude Enterprise chats and projects. The prototype pulls everything for the whole company and searches the text for their names.

The typical eDiscovery flow with the Compliance API starts from the directory instead:

1. List users for one or more organizations with `GET /v1/compliance/organizations/{org_uuid}/users`, following `next_page` while `has_more` is `true`. The Compliance Access Key needs `read:compliance_user_data`.
2. Filter those records against the customer's external records, for instance by matching `email`.
3. Feed the resulting `user_...` IDs into chat and project queries. Chats and messages retrieval accepts them in `user_ids[]`.

The user list contains only active members. Someone already removed will not match in step 2, although their historical activity remains queryable through the Activity Feed for the full retention window under the same ID.